**Sponsorship needed to start an MCP Interest Group**

Backing from two or more Core Maintainers, or from a single Lead Maintainer, is the threshold for launching a Model Context Protocol (MCP) Interest Group, and it has to cover both the group and its Facilitator(s). The request begins on the MCP Discord with the creation template in `#wg-ig-group-creation`, and a Core Maintainer reviews it. Writing the charter and organizing the group come afterward, once sponsors are in place, and fall to the Facilitator(s). SEP-2149, the Final group governance proposal created 2025-01-15, is where this path is defined.